At an agency where two departments each set up their own Claude organization, a front-end developer named Luis finds no approval status on his pull request. Claude has left a comment instead: "More than one Claude organization is connected to this GitHub account".

The missing check is Claude Approvals, which reports on GitHub pull requests who still has to approve. The fix needs an Owner or Claude Ship admin of the Claude organization that should run Approvals, so Luis has to find that person.

That Owner or admin opens **Organization settings > Claude Ship** at https://claude.ai/admin-settings/claude-ship and clicks **Connect** next to the repository's GitHub organization. One step remains after the connection is made: a commit must be pushed to the pull request, which Luis can do himself.